# Reference card: where an argument sits in a Ruby Claude API request

Position and spelling decide whether an option in the Anthropic Ruby SDK is written correctly. The table covers four options.

| Option | Written as | Position | Method |
|---|---|---|---|
| System prompt | `system_:` | top level | `client.messages.create` |
| Automatic cache placement | `cache_control:` | top level | `client.messages.create` |
| Task budget (beta) | `task_budget:` | inside `output_config` | `client.beta.messages.create` |
| Beta opt-in | `betas:` | top level | `client.beta` methods only |

**System prompt.** The underscore at the end of `system_:` keeps the name from shadowing Ruby's `Kernel#system`.

**Cache marker.** `cache_control` is the prompt caching marker, and it can appear at two levels. Inside a block, it marks exactly the block you chose. As a top-level argument of `messages.create`, it is placed for you on the last cacheable block.

**Task budget.** A task budget is a token total for a task, given as a type and an amount. It is nested in `output_config`, and because the feature is in beta, the request also names `task-budgets-2026-03-13`. This request sets 64,000 tokens for Claude Opus 5.6:

```ruby
response = client.beta.messages.create(
  model: :"claude-opus-5-6",
  max_tokens: 16000,
  output_config: { task_budget: { type: :tokens, total: 64_000 } },
  tools: [...],
  messages: [...],
  betas: ["task-budgets-2026-03-13"]
)
```

**Beta opt-in.** `betas:` lists the beta features that a request uses. It isn't valid on the non-beta path, so a call that needs it has to start with `client.beta`, as the example does.